Dele runs infrastructure for a logistics startup and has built a web service that inspects shell commands. He wants every command Claude Code is about to run sent there first, and the service expects a bearer token that he keeps in an environment variable.

An HTTP hook on the `PreToolUse` event does this. `PreToolUse` fires on tool calls, the `Bash` matcher narrows it to the Bash tool, and the `http` type posts the event's JSON to a URL:

```json
{
  "hooks": {
    "PreToolUse": [
      {
        "matcher": "Bash",
        "hooks": [
          {
            "type": "http",
            "url": "https://hooks.example.com/pre-tool-use",
            "timeout": 30,
            "headers": {
              "Authorization": "Bearer $MY_TOKEN"
            },
            "allowedEnvVars": ["MY_TOKEN"]
          }
        ]
      }
    ]
  }
}
```

`timeout` cancels the hook after 30 seconds. `MY_TOKEN` must appear in `allowedEnvVars`, or Claude Code substitutes an empty string in the header. With the Bash sandbox on, Dele also adds the URL's host to `sandbox.network.allowedDomains`.